# Comparison: `/status`, `/usage` and `/workflows` in Claude Code

Three Claude Code commands open views of what is going on, and their contents differ.

| Command | Subject | Contents |
|---|---|---|
| `/status` | The session and its setup | Version, model, account, connectivity |
| `/usage` | Consumption | Session cost, plan usage limits, activity stats |
| `/workflows` | Workflow progress | Running and completed workflows |

**"Which model and account am I on?"** `/status` answers this on the Status tab of the Settings interface, even while Claude is in the middle of a response. The `Session kind` row shows `interactive` unless you're in a background session, which is one that keeps running detached from the terminal. In a background session it shows `background job · attached` when a terminal is attached and `background job · unattended` when none is.

**"What is this costing?"** `/usage` covers it, and `/cost` is an alias. `/stats` is a second alias that opens on the Stats tab, so despite the similar name it isn't `/status`. If your plan is Pro, Max, Ultra, Team or Enterprise, the view breaks down what counts against your plan limits. If you work behind a Claude apps gateway that tracks spend, it shows what you've spent through the gateway.

**"How far along is my workflow?"** `/workflows` opens the workflow progress view. Beyond watching, it offers controls to pause, resume or save workflows.